Ancestralfire is the connector included with the AncestralFire plugin, a genealogy and family history plugin listed in the Claude marketplace. Under the heading "What's included," the plugin's listing states that this connector connects to `mcp.ancestral-fire.com`. It appears alongside a second included component, written in lowercase as ancestralfire, which carries its own description about family history topics.